Every week, a product manager at an insurance software firm sits through a crowded review where colleagues type away until their turn to speak. She suspects the hour is wasted and wonders whether raising it could change anything.

Fiona Fung described the same scene at Code w/ Claude SF 2026. Fung, Director of Engineering for Claude Code and Claude Cowork, said she was once on a team with an expensive weekly review that put a large number of people in a meeting room. Everybody stayed on their laptops, looking up only to give a status report before going back to their screens. She asked, "Why are we having this meeting again? It seems like an expensive use of our time." By her account, that single question made everyone realize the meeting wasn't needed, and the team canceled it. The product manager can ask the same thing aloud at her next review.